The spend chart that Aisha built for her startup's platform team keeps coming out too low. Her script takes only the first model listed for each developer, and several developers used more than one model in Claude Code on the same day.

The Claude API's Claude Code Usage Report (`GET /v1/organizations/usage_report/claude_code`, response type `BetaClaudeCodeUsageReport`) reports token usage and cost by model in `model_breakdown`. That field is an array with one entry per model, so a single record can hold several entries. In one sample record, the user `user@example.com` has an entry for `claude-opus-5-5` with an estimated amount of 186 and a second entry for `claude-sonnet-5-5` with an amount of 42, both for the same day and both in USD cents.

Aisha fixes the chart by looping over every element of `model_breakdown`. She sums the entries for a per-record total and groups by `model` to compare models.